An airport translation kiosk's backend already gets signed identity tokens from SPIRE, the open-source SPIFFE implementation. Its developer assumes Anthropic will need the team's public keys bundled with every token and starts drafting code to attach them.

Claude Platform's Workload Identity Federation makes that code unnecessary when the issuer is registered in `discovery` mode. The backend presents its JWT-SVID, a signed JWT carrying its SPIFFE ID, and Anthropic validates it in two parts. It matches the token's `iss` claim against a federation issuer registered for the organization. It also fetches the JSON Web Key Set (JWKS) from that issuer's discovery document.

The developer's job is therefore configuration: make the tokens carry `iss` (SPIRE Server's `jwt_issuer` setting), register that same URL as the federation issuer, and keep the discovery endpoint publicly reachable over HTTPS.